**`/claude-api preserved-thinking-migration`**

`/claude-api preserved-thinking-migration` is a Claude API skill workflow for a harness that already exists. It targets preserved thinking, under which models such as Claude Fable 5.1 and Opus 5.5 have each `thinking` block checked against the conversation that produced it. The workflow scans for the edits this harness makes, proves them with the API's own response, fixes them one at a time and re-measures. It begins by setting scope, quality bar and baseline, and finishes with two deliverables: the break profile and the changes.

```
/claude-api preserved-thinking-migration
```